**How to prepare a self-hosted runner for Claude Code 2.1.318**

Claude Code 2.1.318 (November 4, 2026) changed several things that operators of a self-hosted runner should check. Work through them in this order.

1. **Search your log scripts.** The orchestrator's log lines changed. The `ok session=…` line, previously printed only at debug level and on stderr, began printing at every log level on stdout, with `reason=…` placed after `jti=…`. The `nack session=…` line began ending its fields with `reason=…` after `retryable=…`. Any script that matches `retryable=true:` or `retryable=false:` needs updating.

2. **Read the spawn reason in your hook.** The release added `CLAUDE_RUNNER_SPAWN_REASON` to the environment of the orchestrator's spawn-runner hook. It tells the hook why Anthropic sent the request, with values such as `runner_lost` or `resumed`. The variable is unset when no reason was sent, so handle that case:

```bash
echo "spawn reason: ${CLAUDE_RUNNER_SPAWN_REASON:-none sent}"
```

3. **Watch the startup output.** A new warning was added for two mistakes with `--release-idle-session-min`. If the flag is the last argument and has no value, it is still ignored. If its value is only spaces, it is still read as `0`. The warning is the only new part, so correct the command line when you see it.

4. **Review `deniedMcpServers`.** URL entries in this deny list for MCP servers were extended to block connectors on self-hosted runners and in cloud sessions, where the session is given the connector's own URL. In other cases, deny the connector by name. The same entries also began blocking Anthropic-provided servers whose upstream URL matches.